Each need in sandboxed code execution on the Claude API maps to the version that introduced it. Having the per-cell time limit stated in the tool description came with `code_execution_20260521`. Programmatic tool calling from inside the sandbox came with `code_execution_20260120`. For these additions, the newer and older versions both remain current. Going past Python to Bash and file operations came with `code_execution_20250825`, the step up from legacy `code_execution_20250522`.